With its replacement cluster tested, a regional airline is ready to shut down the old one that let Claude read crew rosters. The draft change ticket contains a bare uninstall command.

Stopping a departing Helm install of a Claude Enterprise MCP tunnel has a fuller sequence: scale the deployment to zero, wait for the gateway pods to be deleted, and uninstall only if that wait succeeds. Use the departing install's own cluster context and name.

```bash
kubectl -n mcp-tunnel scale deployment/mcp-tunnel --replicas=0
kubectl -n mcp-tunnel wait --for=delete pod --timeout=330s \
  -l app.kubernetes.io/instance=mcp-tunnel,app.kubernetes.io/component=gateway &&
  helm uninstall mcp-tunnel -n mcp-tunnel
```

The wait allows 330 seconds. If it times out, check `kubectl -n mcp-tunnel get pods` for a stuck pod before running the commands again. On Argo CD or `kubectl apply`, leave out `helm uninstall` and the `&&` before it.